Digging into supplier backgrounds is such a common chore that a developer at a coffee roastery doubts she should design the agent from nothing. She would like a prepared starting point.

Claude Managed Agents, Anthropic's hosted agent product, has quickstart templates that the onboarding command accepts by name. The name goes after the subcommand:

```
/claude-api managed-agents-onboard deep-researcher
```

Valid names are the file stems, meaning the file names without their extensions, in the `shared/managed-agents-quickstarts/` folder of the `claude-api` skill. `deep-researcher` is one of them.

She does not have to know a name in advance. Running `/claude-api managed-agents-onboard` alone starts the interview, and once she has described the job, a template that fits is offered once before the interview goes on.